A 0.3 standard deviation effect on math learning was the finding of school-based studies carried out by University of Oxford and JPAL researchers. Anthropic's customer case study equates that effect size with accelerating a year's worth of learning, and says it means progress beyond a typical school year. The tool under study was Rori, the virtual math tutor that Rising Academies developed using Claude for students in Sub-Saharan Africa.